**Permission rules and sandboxing in Claude Code: two layers**

Permission rules allow, ask about, or deny specific Claude Code tools and commands, while sandboxing provides OS-level filesystem and network isolation. They cover different layers. A rule that denies WebFetch blocks Claude's fetch tool and leaves shell commands untouched: if Bash is allowed, `curl` and `wget` can still reach any URL. Bash sandboxing can limit which hosts those commands reach, with the caveat that it isn't a security boundary.